On Monday morning a support engineer at a tutoring company finds that the automated note-taker never got into a Zoom session. Every attempt in the log ends with "owner not in meeting".

The Zoom plugin's Meeting SDK Bot (Linux) guide covers this symptom. The bot joins with an OBF token, acting "on behalf of" a user, and that user, the owner, must be present. The guide suggests four things:

1. Verify that the owner (the OBF token holder) has joined the meeting.
2. Increase `join_retry_attempts` or `join_retry_interval_ms`, which gives the owner more time to arrive before the bot stops trying.
3. Check the meeting start time, and don't attempt to join before the meeting starts.
4. Consider a webhook that listens for the `meeting.participant_joined` event for the owner.